**The single-cell-rna-qc skill for Claude: purpose and audience**

A skill adds a specific ability to Claude. The skill named single-cell-rna-qc adds quality control (QC) for single-cell RNA-seq data. With it installed, Claude follows scverse best practices, filters cells with a MAD-based method (MAD stands for median absolute deviation), and produces comprehensive visualizations of the data.

Two file types are supported: `.h5ad` and `.h5`. A dataset stored under either extension is the kind of input that the skill works with.

The intended users are people who handle single-cell RNA-seq data in their work. Four groups are the skill's audience:

- bioinformaticians
- computational biologists
- single-cell genomics researchers
- data scientists

What these users have in common is a set of three recurring jobs. They need a quick assessment of how good a dataset is, they need to find the low-quality cells and filter them out, and they need the standard QC visualizations. The single-cell-rna-qc skill covers all three without the user having to write the code from scratch.

The skill comes as a ZIP file to download, and it can be used in both Claude Code and Claude.ai. The handling of the file differs between the two products. For Claude Code, the ZIP is unzipped into a local folder on the user's own computer. For Claude.ai, the zip file itself is uploaded.